**Q: I'm new to Claude and just finished one of those research interviews. I like reading the fine print, so is there a policy specifically about how that information gets handled?**

Yes, look for the Supplemental Anthropic Interviewer Privacy Policy. Anthropic Interviewer is the research survey tool available on Claude Free, Pro and Max, and that policy gives more detail on how Anthropic handles Study Participation Data. For sessions completed on or after March 23, 2026, Study Participation Data means your interview responses, any associated survey or study metadata, associated account data, and participation metadata such as timestamps and session identifiers. The supplemental policy is the document to open when you want more than a summary of how those items are treated.